Anselm does everything inside Emacs, including running Claude Code in the `eat` terminal emulator. He knows `eat` can handle synchronized screen updates, but Claude Code doesn't appear to be using them.

Synchronized output is DEC private mode 2026. Emulators such as Emacs `eat` implement its BSU/ESU sequences but don't reply to the capability probe, so Claude Code doesn't auto-detect support. Setting `CLAUDE_CODE_FORCE_SYNC_OUTPUT` to `1` force-enables it on a terminal that supports it:

```bash
export CLAUDE_CODE_FORCE_SYNC_OUTPUT=1
claude
```

The variable has no effect under tmux. It also differs from `CLAUDE_CODE_NO_FLICKER`, which switches Claude Code to fullscreen rendering. `CLAUDE_CODE_FORCE_SYNC_OUTPUT` doesn't change the renderer, which suits Anselm because he wants to keep his current one.